An application on Amazon Bedrock's `bedrock-runtime` may still be getting answers from a Sonnet model that the Claude API no longer offers. Bedrock decides its own model timelines, so Anthropic's retirement on Nov 30, 2026 did not end service there. The model in question is Claude Sonnet 4.5, identified as `claude-sonnet-4-5-20250929`.